**"The search failed, so this is not a "no matches" result"**

This Claude Code tool error takes the place of results when a Grep or Glob search that Claude ran failed before it returned anything. Its opening reads:

```text
The search failed, so this is not a "no matches" result: matches may exist.
```

The message goes on to say that what happened to the search program, ripgrep, is not known and that no results were read. Whether matches exist therefore remains an open question. On its first appearance you have nothing to do, since the message itself asks Claude to run the search once more.